# Troubleshooting: The MCP Registry Grants Only My Personal Namespace

**Symptom.** After GitHub authentication with the `mcp-publisher` CLI, you can publish to the official MCP Registry (in preview) under `io.github.<your-username>/*` but not under `io.github.<orgname>/*`. The personal namespace is always granted, so having it tells you nothing about organization access. Check these causes in order.

**Cause 1: you are a member, not an Owner.** The registry inspects your membership role and grants an organization namespace only to Owners. Plain membership is no longer enough, which stops members from publishing or overwriting servers under the organization's name.

**Cause 2: you used the interactive login.** Plain `mcp-publisher login github` runs a device flow against a GitHub App. User tokens from a GitHub App cannot read organization memberships, so GitHub returns an empty list and the registry sees no organizations that you own. Everyone is currently affected, Owners included, and making your membership public does not help. The tracking issue is #1468 in `modelcontextprotocol/registry`. Two paths can prove your role: GitHub Actions, which publishes via OIDC and is unaffected, or a Personal Access Token (PAT):

```bash
mcp-publisher login github --token <YOUR_TOKEN>
```

**Cause 3: the PAT cannot read your role.** This failure is silent, because such a token still publishes to your personal namespace. A classic PAT needs the `read:org` scope. A fine-grained PAT needs **Organization permissions → Members → Read-only**; without it, GitHub returns no organization membership for the token.

**Cause 4: the fine-grained PAT belongs to another owner.** Each fine-grained PAT is bound to a single resource owner and sees only the organization it was created for. Create one for the organization whose namespace you want.